Fund finance work follows set rules in Excel and is subject to audit. Those two traits, according to Anthropic's guide "The AI investment firm", determine which Claude product matches tasks like closing the month or running a shadow net asset value (NAV) against the administrator's figure. The match that the guide names is Claude for Excel with fund-administration skills, alongside the rest of the Claude for M365 suite.